**Q: Why does the restore for self-hosted Claude Managed Agents create `<database>_restored` instead of using the live database, and what do I do first?**

A: Start by stopping your clients and any workers that you started yourself. The backup then goes into its own database, `<database>_restored`, so that a failed load can't harm your current one.

The second database brings a risk of its own. Any PostgreSQL role can connect to a new database and read its live session text. If your current database restricts `CONNECT` or has default privileges, repeat those settings on `<database>_restored` right after you create it.